**How much schema rewriting should I plan for?**

*My manager wants an estimate. We're wrapping an internal MCP server as custom tools for a self-hosted sandbox, and I'm dreading hand-editing every single definition.*

Expect to edit the exceptions only. With Claude Managed Agents (beta), most MCP schemas pass through unchanged. The MCP `name`, `description` and `inputSchema` map one to one onto a custom tool's fields, and the SDK's MCP helpers keep the server's names and descriptions. JSON Schema keywords that MCP servers commonly emit, including `additionalProperties` and `title`, are accepted in `input_schema`.

Budget time for tools that break a rule: names with disallowed characters or reserved prefixes, names that collide, empty descriptions, a reference keyword such as `$ref` anywhere, a top-level `oneOf`, `anyOf` or `allOf`, or an invalid property name.